`json.loads()` in Python and `JSON.parse()` in JavaScript are the recommended ways to read serialized tool inputs from Claude on the Claude API. Work with the parsed value, and never do raw string matching on the serialized input, because Unicode and forward-slash escaping differs between Claude model versions. In this Python example, `serialized_input` holds the tool input as JSON text:

```python
import json

tool_input = json.loads(serialized_input)
```